**Which approval a Jamf AI use case needs**

An HR partner at Jamf drafting job descriptions in an approved tool such as Claude Enterprise needs no special approval; that is the Express lane. Someone configuring a custom Skill or an MCP connector must provide documentation and pass department-level review, which places the work on the Toll Road. A fully custom API implementation calls for sign-off on both architecture and security and takes the Off-Road path. Together these make up Jamf's governance model, "One Framework, Three Roads."